**`content_scan.status` of `errored`**

`errored` is the `content_scan.status` for a plugin scan that ended in an error, and in the Claude Enterprise Plugins API such a scan comes with no `assessment`. A security inventory therefore tests the status directly. When the `reason` is `null`, it remains so for as long as the compliance configuration that prevented the scan is in place. During that time the `errored` test flags the same plugin on each run of the job.